**Separating reading from acting in Claude Managed Agents**

Text on a webpage can tell an agent to use a powerful tool that it holds. In Claude Managed Agents (beta), one answer is to divide the work among three agents in a single multiagent session.

The *lead* is the agent that the session runs. It has no built-in tools. It reads your message and whatever the other agents send back, and it hands each of them a task. The `predefined_agents` list of its `subagents` names the other two. The *fetcher* holds only `web_fetch` and `web_search`, each restricted with `allowed_domains`, and returns short results in a format that its system prompt specifies. The *writer* holds the tools that write files, run commands or change records, and it has no web tools.

Two paths stay open in this arrangement. Fetcher results are built from untrusted pages, and the lead can forward that text to the writer, so the writer's tools belong on the `auto` or `always_ask` permission policy. In the other direction, the fetcher can send some of what it reads to the sites on its `web_fetch` list and to the search provider through its queries.

The separation also covers only tools and conversations. All agents in one multiagent session share the sandbox, the files in it and the vault credentials. A stronger boundary takes two sessions, each with its own environment and vault, with your application carrying only fixed fields, such as an order ID, from one to the other.

Whole workloads with different trust levels belong in separate workspaces. Confine each workload to one workspace, preferably through a Workload Identity Federation rule enabled only there, and otherwise through an API key scoped to it. A workload with access to several workspaces can act in any of them.